Model choice follows from a dependency when a Claude Messages API request carries Skills. Every Skill, whether pre-built by Anthropic or uploaded as custom, needs code execution, so the request should use a model that supports it. To find one for Agent Skills (organized folders of instructions, scripts, and resources), consult the models named in the API support section for the code execution tool.